The custom OpenTelemetry collector option in Claude for M365 sends audit telemetry from Claude for Excel, PowerPoint, Word, and Outlook to a collector that the organization operates. Two groups can use it. The first is Claude Enterprise organizations. The second is direct-provider deployments, meaning those that run on Amazon Bedrock, Google Cloud Vertex AI, Microsoft Foundry, or an LLM gateway.